**`terraform destroy` and an archived memory store**

`terraform destroy` doesn't remove a Claude Managed Agents memory store that someone archived outside Terraform. The Anthropic Terraform provider stops managing the store once it is archived, so the command succeeds while the store, and any documents it still holds, remain. Cleanup goes through the API: list stores with `include_archived` to get the store's ID, and delete the store using that ID.